A game studio runs its build-management tools in a shared Kubernetes cluster and is connecting them to Claude. The engineer assumes that the new component in front of those tools will turn away strangers, so he hasn't looked at which other workloads can talk to it.

That assumption is wrong for an MCP tunnel in Claude Enterprise. The tunnel stack's proxy does not authenticate whoever calls it. Any process able to reach the proxy is therefore able to reach the studio's MCP servers.

The Helm chart includes a NetworkPolicy for this exposure, which blocks all ingress to the pods. The block takes effect only when the cluster's network plugin enforces the policy. As part of preparing the install, the engineer should check that his cluster's plugin does enforce it, because the policy's presence alone doesn't keep other processes away from the proxy.